# Choosing a tool hook event in the TypeScript Agent SDK

Six values of the `HookEvent` type concern tools and permissions: `PreToolUse`, `PostToolUse`, `PostToolUseFailure`, `PostToolBatch`, `PermissionRequest` and `PermissionDenied`. The data that your hook callback needs decides among the first four. All of their inputs extend `BaseHookInput`, the shared base type.

**You need the tool's name and arguments only.** Use `PreToolUse`. `PreToolUseHookInput` adds `hook_event_name: "PreToolUse"`, `tool_name: string`, `tool_input: unknown`, `tool_use_id: string` and an optional `mcp_server`. It has no response field and no error field.

**You need what the tool returned.** Use `PostToolUse`. `PostToolUseHookInput` repeats `tool_name`, `tool_input`, `tool_use_id` and the optional `mcp_server`, sets `hook_event_name` to `"PostToolUse"`, and adds `tool_response: unknown` along with an optional numeric `duration_ms`.

**You need the failure.** Use `PostToolUseFailure`. Its input has `hook_event_name: "PostToolUseFailure"`, the same three tool fields, a required `error` string, and three optional fields: the boolean `is_interrupt`, `duration_ms` and `mcp_server`. Do not look for `tool_response` there, because that type does not declare it.

**You need one call per batch.** Use `PostToolBatch`, which fires once after every tool call in a batch has resolved and before the next model request.

| Field | `PreToolUse` | `PostToolUse` | `PostToolUseFailure` |
|---|---|---|---|
| `tool_response` | no | required | no |
| `error` | no | no | required |
| `duration_ms` | no | optional | optional |
| `is_interrupt` | no | no | optional |

The `mcp_server` field identifies a tool that comes from an MCP server and requires Agent SDK v0.3.274 or later.